Service apps that obtain an account-level token grant for a Zoom WebSockets integration run in Server-to-Server OAuth mode, abbreviated S2S. For that mode, the websockets skill in the Zoom plugin for Claude (partner-built, hosted in anthropics/knowledge-work-plugins on GitHub) calls for a value taken from the Server-to-Server OAuth app credentials in Zoom Marketplace. The `.env` key that holds it is `ZOOM_ACCOUNT_ID`, and the skill ties its requirement to S2S OAuth mode.

```
ZOOM_ACCOUNT_ID
```